**Asking an on-call agent how sure it is**

A human on call may want to know how strongly an agent holds its diagnosis and what would overturn it. The prompt line "State confidence as high/medium/low and say what evidence would change your mind." requests both. Anthropic's `agent-sdk-workshop` offers it as a system prompt addition to try in the SRE / Incident Response Agent breakout, under the name confidence calibration.